**The `dependentAssets` parameter**

`dependentAssets` is the second parameter of `client.init()` in the Zoom Video SDK for Web, and it selects where the SDK's assets are loaded from. The Zoom plugin's video-sdk skill in Anthropic's knowledge-work-plugins repository gives four options:

- `'Global'`, the default, uses `https://source.zoom.us/videosdk/{version}/lib/`.
- `'CDN'` uses `https://dmogdx0jrul3u.cloudfront.net/videosdk/{version}/lib/`.
- `'CN'` uses `https://jssdk.zoomus.cn/videosdk/{version}/lib`.
- A custom value is the full path to self-hosted assets.

```javascript
await client.init('en-US', 'Global', { patchJsMedia: true });
```